An audiobook studio's agent normalizes chapters with a blocking Python function, and three such calls can be active together. The developer assumes that ending a job gives each call its own grace period and then kills it. Both assumptions are wrong for Claude Managed Agents (beta) on a self-hosted Python SDK worker.

When a session is stopped, the worker normally cancels in-flight tool calls. A synchronous custom tool, one defined with `@beta_tool`, is the exception: the Python worker has no way to cancel it. The worker waits up to 150 seconds in total for such calls, so the three share one allowance. Once that runs out, it posts an error result for each unfinished call and leaves the function running.

An error result therefore doesn't mean the audio processing has ended. Passing `force=True` to the stop call doesn't help, since a forced stop ends no tool call sooner.